Running into a model's limit halfway through a conversation can be avoided by checking a task's size against the context window beforehand. That window is the working memory of a large language model, and content can quietly fall off its edge. Placement of information matters too, and three strategies address it: front-loading, chunking and re-supplying critical information. Both the advance sizing and these context-placement strategies are part of "AI capabilities and limitations" on Claude Academy.